Creating a paid or promoted job, editing an existing job, closing an existing job, and managing applicants all fall outside what one Claude marketplace plugin for LinkedIn hiring does. Its scope is drafting, reviewing, and posting a single free job for eligible LinkedIn members. The plugin with these boundaries is LinkedIn Hiring Pro.